**How to Replace the Beta Header for Fine-Grained Tool Streaming**

Some integrations still send the `fine-grained-tool-streaming-2025-05-14` beta header to receive tool input as Claude produces it, unbuffered and without JSON validation. The per-tool field `eager_input_streaming` replaces that header on Claude Platform. These steps move an integration over.

**Step 1: Confirm the platform.** Fine-grained tool streaming is stable and reachable through the Messages API on seven platforms. The Claude API and Microsoft Foundry are two of them. AWS contributes three: Claude Platform on AWS, Amazon Bedrock, and Amazon Bedrock (bedrock-runtime), each for all models. Google Cloud contributes the last two, because Claude Models on Google Cloud supports the feature for all models in its Google managed version and in its Anthropic managed version.

**Step 2: Mark the tools.** Add the field to each user-defined tool whose input should stream early:

```json
{
  "name": "get_weather",
  "description": "Get current weather for a city",
  "eager_input_streaming": true,
  "input_schema": {
    "type": "object",
    "properties": {"city": {"type": "string"}},
    "required": ["city"]
  }
}
```

**Step 3: Remove the header.** While the header is present, tools that leave the field unset stream without buffering. Once it is gone, those tools return to standard buffered streaming. Removal is mandatory for a request with a computer use or browser use toolset entry, since the API rejects that combination with the header.

**Step 4: Keep streaming enabled and guard the parse.** The request must still enable streaming. Concatenate the `partial_json` fragments, parse at `content_block_stop`, and handle failure, because the result may be partial or invalid JSON.